Before Claude can run AI-moderated customer interviews through this marketplace connector, the user needs an account with the service and must sign in using OAuth. The workspaces Claude then operates in are the ones already open to that user. These are the access requirements stated in the Claude marketplace listing for Perspective AI.